**Claude Sonnet 5.6: background compaction availability**

Claude Sonnet 5.6 supports background compaction, a beta Messages API feature that summarizes a conversation while it continues on its full history. Support covers the Claude API, Amazon Bedrock (bedrock-runtime), Claude Platform on AWS, Claude Models on Google Cloud (Google managed), Microsoft Foundry (hosted on Anthropic) and Microsoft Foundry (hosted on Azure). Amazon Bedrock, as distinct from its bedrock-runtime counterpart, does not list Claude Sonnet 5.6 for this feature.